**`#auth-wg-tool-scopes` and `#auth-wg-fine-grained-authz`**

`#auth-wg-tool-scopes` and `#auth-wg-fine-grained-authz` are former Model Context Protocol (MCP) Discord channels, both active at consolidation and now archived read-only. The first handled per-tool scope advertisement, step-up authorization and client-side scope accumulation; it continues as a thread in `#auth-ig`, the MCP Authorization Interest Group's channel. The second handled Rich Authorization Requests (RFC 9396), structured denials and remediation hints; it continues in the `#auth-ig` SEP-2643 / fine-grained authorization thread.